Devon leads a platform team and wants Claude Code's activity to show up on an internal dashboard. His current fix is a shell script that reads event data and forwards it with `curl`.

Claude Code hooks, the handlers that run automatically at lifecycle events, each carry a `type` field that decides how they run. Devon's script uses the most common value, `"type": "command"`, which executes a shell command. An HTTP hook fits his goal directly. The four alternatives to `command` are:

- `"type": "http"` POSTs the event data to a URL.
- `"type": "mcp_tool"` calls a tool on a configured MCP server.
- `"type": "prompt"` performs a single-turn LLM evaluation.
- `"type": "agent"` performs multi-turn verification with tool access. Agent hooks are experimental and may change.

Devon replaces the wrapper script with a hook whose type is `"http"`.